**"Continuing the partial response" in fallback credit**

Continuing the partial response is the retry form in which the refusal's assistant content is appended to the request. Claude's fallback credit beta (`fallback-credit-2026-07-01`) demands it when server tools ran before the refusal, and says so with a 400 `invalid_request_error`:

```text
fallback_credit_token: this token must be redeemed by continuing the partial response (append the assistant content from the refusal)
```

If the request also set an output format or forced a tool, continuing is unavailable and the token can't be redeemed.